**Q: My Claude Managed Agents prototype works. Which cookbook helps with running it for real, ideally without holding a connection open the whole time?**

That is the subject of `CMA_operate_in_production.ipynb` in anthropics/claude-cookbooks. Its production setup topics are MCP toolsets, vaults for per-end-user credentials, `inference_geo` pinning for residency, and the resource lifecycle CRUD verbs (create, read, update, delete).

For avoiding open connections, it shows webhook patterns built on two events, `session.status_idled` and `session.budget_reached`. They support human-in-the-loop handling and cost supervision without long-lived connections. The notebook's vault-backed MCP example needs `GITHUB_TOKEN` set, and a fine-grained personal access token with public-repo read is enough.